An engineer automating invoice matching for a plumbing supplier has a coding agent write his Claude integration in Java. Unsure which setters exist, the agent creates a small side program that prints every method of several SDK classes. The build gets pushed to the background, and the agent spends its time checking again and again whether it has finished.

With the Anthropic Java SDK, compiling and running a separate reflection program to enumerate members is a poor approach. The first build is slow enough to be backgrounded in many environments, and that produces the polling loop. Names can be found quickly with `jar tf <anthropic-java-core jar> | grep -i <term>` or `javap -classpath <jar> com.anthropic.models....`. The agent should then write the real code using those names and compile it. If a member is wrong, the compiler's `cannot find symbol` error points at it.